At a furniture wholesaler, an operations engineer named Priya is asked to automate a chore that staff perform by hand on an office computer. The job involves opening a couple of programs and moving between their windows. Her first attempt was to describe each screen to Claude in writing and then carry out the suggested steps herself, which left her doing all the actual work.

Anthropic's Computer Use is built for this kind of need. It is a collection of tools, rather than one single tool, that allows Claude to interact with a full desktop computer environment. Because the chore lives on a desktop, Priya should build her automation around Computer Use, so that Claude interacts with the computer environment itself instead of depending on her written descriptions of it.